**Does the Admin API's List Tunnels call return a plain JSON array? My parser is treating it like one.**

It returns an object, so your parser needs to look one level down. The response of `GET /v1/organizations/tunnels`, the Anthropic Admin API endpoint that lists an organization's MCP tunnels, has two fields. `data` is an array of `BetaOrganizationTunnel` objects, one per tunnel on the current page. `next_page` is either a string, an opaque cursor for fetching the next page, or `null` when there are no more results. Read the tunnels from `data` and check `next_page` to decide whether to request again. This endpoint is deprecated and will be removed after a migration window, with `/v1/tunnels` on the Claude API as its successor.